**Q: First time using Claude's Message Batches API from Rust. At what point do I ask for the results, and how do I loop over them?**

Ask once the batch has ended, meaning its `processing_status` is `MessageBatchProcessingStatus::Ended`. In the Anthropic Rust SDK, you then call `batches.results(&batch.id).await?` and pull the result lines out one at a time with `try_next`:

```rust
let mut results = batches.results(&batch.id).await?;
while let Some(line) = results.try_next().await? {
    println!("Result for {}", line.custom_id);
}
```

Declare the binding as `let mut results`, and keep both `.await?` calls: one on `results(...)` and one on each `try_next()`. The `while let` loop stops when no lines remain. Each line carries `custom_id`, the label you gave the request, and `result`, its outcome. Lines arrive in any order.